Beekeepers send hive photos' captions and notes to an advice app, then wait for a lengthy seasonal plan. The app calls the Messages API directly on the Claude API, and its developer assumes Claude Opus 5.6 can be sped up there.

Fast mode does address the wait, generating up to 2.5x more output tokens per second at premium pricing, but Claude Opus 5.6 is not among the Claude API's fast mode models. The Messages API on the Claude API lists four: Claude Fable 5.2, Claude Mythos 5.2 and Claude Opus 5.5 as available, and Claude Opus 5 as a research preview needing account manager access and the `fast-mode-2026-02-01` beta header.

Choosing Claude Mythos 5.2 in Python:

```python
client = anthropic.Anthropic()

response = client.messages.create(
    model="claude-mythos-5-2",
    max_tokens=4096,
    speed="fast",
    messages=[{"role": "user", "content": "Plan spring inspections for six hives"}],
)
```